**Scenario forecasting with Claude: how the request is built**

Claude Academy's forecast scenarios use case gives Claude one job with five parts. Claude pulls the latest actuals into a financial driver model, extends that model through the next four quarters, runs base, upside and downside scenarios, lists the assumptions it changed in each, and writes a one-page memo in plain English for a leadership review. A driver model is a forecast whose results are calculated from underlying assumptions, and the driver tree is the structure that links those assumptions to the results.

Three phrases in the request decide how useful the output is.

The first is "pull the latest actuals into the driver model." Actuals are the recorded results of the period that just closed. Loading them first rebases the forecast on that period, which gives all scenarios one shared true-up, meaning one common starting point corrected to real results. The planning cycle also stops waiting for someone to roll the model forward by hand.

The second is the naming of base, upside and downside together. When Claude produces the three cases in a single run, they stay on the same driver tree. Any gap between them then comes from assumptions that you can defend.

The third is "list the assumptions you changed and by how much." This instruction creates an audit trail, which is what leadership asks for first. It also splits the explanation across two documents: the assumptions log shows what changed, and the memo explains why the scenarios differ.